Dmitri, a network engineer, hosts a Claude Code runner behind an egress proxy, the gateway that outbound traffic has to pass through. His proxy demands a newly issued credential on each connection, so a fixed value set once at startup is no use.

Claude Code 2.1.238, released August 20, 2026, added two options to `claude self-hosted-runner` for this kind of proxy:

- `--proxy-authorization-command`
- `--proxy-authorization-file`

Both exist for egress proxies that require a freshly issued `Proxy-Authorization` header on every connection. They are options of the self-hosted runner command, so Dmitri adds the one he chooses when he launches `claude self-hosted-runner`. The host needs version 2.1.238 or later, which he can verify by running `claude --version`.